**Printing a subagent's words to the terminal as they arrive**

*For debugging, I'd love to tail what a subagent is writing in my Claude Managed Agents session, sort of like watching a log. What's the smallest Python loop?*

Open the subagent's thread stream with event deltas (beta) enabled. `child_thread` is a thread whose `parent_thread_id` isn't null. Its ID goes first, and the session ID is a keyword argument:

```python
with client.beta.sessions.threads.events.stream(
    child_thread.id,
    session_id=session.id,
    event_deltas=["agent.message"],
) as stream:
    for event in stream:
        match event.type:
            case "event_delta":
                print(event.delta.content.text, end="")
            case "agent.message":
                print()
                for block in event.content:
                    if block.type == "text":
                        print(block.text, end="")
                print()
            case "session.thread_status_idle":
                break
```

The fragments are a best-effort preview and may stop early under load. The text blocks in the buffered `agent.message` are the authoritative record.